**Finding out which MCP server didn't connect**

When an agent built with the Claude Agent SDK is missing its external tools, the first thing to learn is which Model Context Protocol (MCP) server failed to connect. While iterating over `query()` messages in Python, look for a `SystemMessage` whose subtype is `"init"` and read the server entries from its `data`:

```python
if isinstance(message, SystemMessage) and message.subtype == "init":
    for server in message.data.get("mcp_servers", []):
        if server.get("status") == "failed":
            print(server["name"])
```

TypeScript exposes the list directly as `message.mcp_servers` on the same `init` message:

```typescript
if (message.type === "system" && message.subtype === "init") {
  for (const server of message.mcp_servers) {
    if (server.status === "failed") console.error(server.name);
  }
}
```